A food-delivery startup charts its outbound calls by hostname, and an engineer wants one dashboard panel for all the Claude traffic from its menu-translation service. Her filter matches one fixed address. It catches the first deployment and misses a second one configured for a different AWS region.

The filter misses it because Claude Platform on AWS, the Anthropic-operated route to the Claude API through AWS infrastructure, puts the region inside the hostname:

```
https://aws-external-anthropic.{region}.api.aws/v1/...
```

Each deployment's region fills the `{region}` slot, so two regions mean two hostnames. That region comes from a constructor argument on the SDK client or from the `AWS_REGION` environment variable; it is required, with no default. Her panel should match hosts that start with `aws-external-anthropic.` and end with `.api.aws`, letting the middle part vary.